To subscribe to things that happen in an upstream system over the Model Context Protocol (MCP), and to get those events through a webhook, a push or repeated polling, developers look to the official extension named Events. Its home is `modelcontextprotocol/ext-events` on GitHub. Implementers should account for its status: Events is a Beta extension, so breaking changes are allowed although expected to be rare. No destination has been stated yet, so it remains open whether Events becomes Stable or moves into Core, the core MCP specification.